**Q: I assume the RingCentral plugin for Claude can post any Adaptive Card I design, with whatever version and actions I like. Is that so?**

No, there are firm limits. The plugin's manage-adaptive-cards skill works only within what its listing calls the supported contract: Adaptive Cards version 1.3, with `Action.OpenUrl` and `Action.Submit` as the only actions. A card that relies on another version or on any other action type falls outside that contract.

Within those bounds, the skill handles four operations on Adaptive Cards in RingCentral Team Chat. It composes them, posts them, updates them and deletes them, acting for the authenticated user, meaning the person signed in. If you are planning a card for this skill, design it for version 1.3 and restrict its actions to those two.